A revenue operations analyst has been asked by her manager what a certain data vendor actually offers and which teams would use it. She wants a plain summary of its size, the kinds of data it holds and its uses.

Lusha's listing in the Claude marketplace supplies that summary in the vendor's own terms. It describes Lusha as a B2B (business-to-business) database and sales intelligence platform with 300M+ verified contacts, direct emails, phone numbers and mobile numbers, plus actionable buyer signals. The listing names three uses: prospecting, data enrichment and lead enrichment, where enrichment means adding details to existing records. It places these across sales, marketing and RevOps (revenue operations) workflows. In her note, the analyst can report the 300M+ figure as the listing's claim and point out that her own function is one of the three named.